**Choosing a multiple in the initiating-coverage skill**

The Task 3 valuation workflow of the initiating-coverage skill, found in the equity-research plugin of anthropics/financial-services, checks that the multiple used in a comparable companies analysis suits the company. For mature companies it treats EV/EBITDA as appropriate, meaning enterprise value divided by earnings before interest, taxes, depreciation and amortization. For high-growth companies it treats EV/Revenue, enterprise value divided by revenue, as the appropriate choice. The check appears among the task's comparables quality checks.